**Porting a streaming Claude app from Python to TypeScript**

A team that moves a streaming service between languages may find refusals surfacing that used to be retried. The case is a refusal sent before the first output and carrying no credit token (a token that refusals can have with the `fallback-credit-2026-07-01` beta). In TypeScript, C#, Java, and Ruby it is returned to the caller, while Python, Go, and PHP try the fallback model. The difference lies in each SDK's client-side refusal fallback middleware (beta), which TypeScript names `betaRefusalFallbackMiddleware()`.